**How is executor output billed?**

*Billing question. The browser runs on my hardware, so whatever I hand back to Claude from it is free, right?*

No. Claude's browser use tool (`browser_toolset_20260801`) follows standard tool use pricing, and the tool results produced by your executor, the code that performs each browser action, consume tokens when you return them.

Two kinds of output count. Screenshots and `zoom` images placed in tool results are billed as image input. Text results consume tokens too, including accessibility trees, page text, and console or network entries.

Both come in addition to the toolset definition, which adds about 6,600 input tokens to a request with the default members. The response's `usage` reports the exact count for each request.